# Shaping Tools and Widgets in an MCP App

An MCP app is a standard MCP server that also serves UI resources: interactive components, called widgets, that render inline in the chat. The `build-mcp-app` skill, part of Anthropic's `mcp-server-dev` plugin in the `claude-plugins-official` repository, gives several rules for dividing work between tools and widgets.

The first rule is one widget per tool. A single tool should lead to a single focused widget and a single clear result shape. The skill warns against a mega-widget that does everything, on the grounds that Claude reasons far better about the focused arrangement.

A focused widget may still have more than one layout. When one use case is "show one result in detail" and another is "show many results side-by-side", the skill says not to make two tools. One tool accepts `items[]`, and the widget chooses the layout: `items.length === 1` gives a detail view, and a larger count gives a carousel. The server schema stays simple, and Claude decides naturally how many items to send.

The tool's description has to mention the widget. According to the skill, the description is all Claude sees when deciding what to call, and a phrase such as "Opens an interactive picker" is what leads Claude to use the tool instead of guessing an ID.

Read-only tools get a rule of their own. A widget that only displays data, such as a chart or a preview, should not need a user action before the tool completes. The tool returns the display widget and a text summary in the same result, so that Claude can continue reasoning without waiting.